Building a research assistant on the Claude API, Arjun has three things he resends constantly: tool definitions, a system prompt and recurring message content. He assumed he would have to pick just one of them to store for reuse.

Prompt caching does not force that choice. A single request can hold multiple cache breakpoints, the points marked with `"cache_control": {"type": "ephemeral"}`. Their order matters and runs as follows:

1. Tools, if provided
2. System prompt, if provided
3. Messages

Arjun can therefore place one breakpoint on his last tool and another on his system prompt's text block in the same request. Because tools precede the system prompt, a new system prompt with unchanged tools can still get a partial cache read for the tools, provided the tools alone reach the minimum cacheable length.